**Q: Can I have `scaffold_script` drop a `CLAUDE.md` and `.mcp.json` into the workspace so the eval picks them up? Or point `add_dirs` at a folder that has them?**

Neither approach works in `claude plugin eval`. Project-level Claude Code configuration doesn't load in a run: no `.claude/` directory, `CLAUDE.md`, or `.mcp.json` is loaded, whether it sits above the workspace or inside it. That holds even for a file written by the case's `scaffold_script`, the script that supplies files and git state when you pass `--scaffold`. Directories listed in `add_dirs` grant read access only. If a case needs skills, agents, hooks, or MCP servers, ship them in the plugin under test.